**Why a Managed Agents client on Amazon Bedrock should not wait for idle on decided custom tool calls**

A session that still has other work stays in the `running` state, which means `session.status_idle` can be long delayed, or never come, for a particular custom tool call. A client in the beta Managed Agents API therefore responds immediately when the call already shows a permission decision. A denied call (`deny`) is not run. A call needing approval (`ask`) is answered with `user.tool_confirmation`. A permitted call (`allow`) is executed and its output returned in `user.custom_tool_result`. The decision is the `evaluated_permission` field of the `agent.custom_tool_use` event.